Drone photos of rooftops are the main asset of a solar installer's quoting app. Its survey tool attaches a picture to every reply, and those replies started being rejected once Claude began calling the tool from a script over many addresses.

Calling tools from a script is programmatic tool calling: Claude's code runs in a code execution container (`code_execution_20260120` or later on the Claude API) and calls the app's tools from there. A `tool_result` that answers such a call accepts only two forms of `content`, a plain string or `text` blocks. Image blocks, document blocks and every other content block type are rejected. The fix is to send the survey's measurements as text that the script can parse:

```json
{
  "type": "tool_result",
  "tool_use_id": "toolu_01",
  "content": "{\"roof_area_m2\": 84, \"pitch_deg\": 30, \"facing\": \"south\"}"
}
```